**Memory backend helpers: four SDKs, no access control**

The memory backend is the developer's code that stores files for the Claude API memory tool, the client-side tool that lets Claude keep information in `/memories` between sessions. Four SDKs supply helper classes or functions for writing it: Python, TypeScript, Java and C#. The reference implementations come without built-in access control. In a system with multiple users, the developer therefore implements two things in the tool handlers: authentication, and a memory directory for each user.